**Q: I'm helping a teammate add streaming to a Claude app whose client has a custom `base_url`. I have no idea what sits behind that URL. Is it safe to turn on eager streaming for our file-writing tool?**

Leave it off until you know. `eager_input_streaming: true` is a field on a tool definition that makes the Claude API send tool-input fragments as they are generated, without buffering the whole parameter first. A custom `base_url` can point at a proxy or gateway in front of the API, and such a layer may reject the field.

Ask your teammate whether the upstream is the real Claude API. If they confirm it, set the field. Without that confirmation, omit it and accept the buffered default, in which nothing arrives for a large parameter such as a file body until it is fully generated.